`multiagent_20261001`, used as the `type` of the `multiagent` block in a Claude Managed Agents (beta) agent definition, lets one agent combine subagents, dynamic workflows and an advisor model, with each one switchable on or off.

```json
{
  "multiagent": { "type": "multiagent_20261001" }
}
```

With only this setting, `subagents` and `workflows` are both enabled, and each has `inline_agents` enabled. The `inline_agents` setting governs agents that the agent or a workflow defines itself. Amazon Bedrock doesn't offer this type or advisor models.